A $25.00 spending limit on a Claude Managed Agents (beta) session is written as `"2500"`, because budget amounts are expressed in cents and supplied as strings. Writing `"25"` would mean 25 cents. With the Rust SDK, the string goes into the `.amount(...)` method of `BetaMonetaryAmount::builder()`, next to `.currency(BetaCurrency::Usd)`.

```rust
let twenty_five_dollars = BetaMonetaryAmount::builder()
    .amount("2500")
    .currency(BetaCurrency::Usd)
    .build();
```